**Reading a model comparison table: an invoice-matching agent**

An agent on the Claude API matches invoices to purchase orders through a loop of tool calls. Its owners want shorter tasks, so they run three Claude models on their eval: the current one, a smaller one and a larger one. Testing in both directions is deliberate. A smaller model usually offers a shorter time to first token (TTFT) and a higher output speed, while a more capable one sometimes needs fewer turns.

The figures below are made up for illustration and describe no real model.

| Candidate | Calls per task | Output tokens per task | Seconds per completed task |
|---|---|---|---|
| Smaller | 9 | 6,000 | 44 |
| Current | 6 | 2,000 | 40 |
| Larger | 4 | 1,500 | 35 |

The last column decides the ranking, because candidates are compared in seconds per completed task. The token column sits beside it to explain the outcome.

In this scenario the smaller model loses. It wrote three times as many tokens as the current model and made more calls, which handed its speed advantage back. A faster model is not automatically a faster task.

The larger model wins on time by finishing in fewer calls. That does not end the analysis, since a larger model is a latency lever that costs money. The team works out what it adds per task and checks that amount against the application's cost limit. A higher effort level, the setting for how many tokens a model spends, would face the same check.

On another workload the order could be reversed, and only that workload's eval would show it.